# Worked example: reading a plugin marketplace's synchronization state

Suppose a Claude Enterprise administrator calls List Plugin Marketplaces (`GET /v1/organizations/plugin_marketplaces`, part of the Plugins API) and finds this object, shown without some of its fields:

```json
{
  "type": "plugin_marketplace",
  "id": "marketplace_01HxQ3v9KpZ2mTn8RwLc4Ys7",
  "name": "engineering-tools",
  "owner": { "type": "organization" },
  "source": "github",
  "sync_status": "failed_auth",
  "last_sync_read_sha": "9fceb02d0ae598e95dc970b74767f19372d61af8"
}
```

The identifying fields come first. `type` is always `plugin_marketplace`, the `id` starts with `marketplace_`, and `name` never changes during the marketplace's lifetime. `owner` is the organization or, for a personal marketplace, the member. The full object also carries `created_at` in RFC 3339 format.

`sync_status` reports how the latest synchronization from the Git repository turned out. Its named values are `success`, `in_progress`, `failed_content`, `failed_transient`, `failed_auth` and `failed_limits`; it stays null until a first attempt, which makes it permanently null for a `manual` (upload-based) marketplace.

Here the status is `failed_auth`, so the commit hash needs care. `last_sync_read_sha` names the commit read by the last attempt that reached the repository, and attempts ending `failed_auth` or `failed_transient` do not update it. The hash above therefore comes from an earlier attempt. It also does not prove that the content was accepted, because the field records the read either way. It would be null had no attempt yet read the repository.

To date the failure, the administrator reads `last_sync_ended_at`, the RFC 3339 time at which the most recent finished attempt ended, whatever its outcome. On a repository marketplace that has never been synchronized, it holds the creation time instead. Both `last_sync_` fields are null for marketplaces that have no repository synchronization.